**Worked example: one coding session, kept append-only**

A coding agent runs on Claude Fable 5.1 through the Claude API and replays its `thinking` blocks. Each block verifies only if the earlier conversation is unchanged, so the harness handles every event by appending.

**An MCP server connects late and offers `search_docs`.** The harness appends the definition to `tools` with `defer_loading: true`, a safe addition while the tool is unreferenced. A `tool_addition` block in an appended `role: "system"` message announces it. Appending it as a regular tool would have failed the check.

**The `list_branches` description goes stale.** It embeds a live branch listing, and regenerating it would cause `tool_schema_changed` (kind `tools_changed`), the break for unchanged names with altered descriptions or schemas. Dates, refreshed tokens and versions trigger it as well. The harness keeps replaying the stored definition. Because this deployment lacks the `inline-tools-2026-09-15` beta, new wording needs a new name, so it adds `list_branches_v2` as a deferred tool. With the beta, an appended `tool_addition` carrying the revised definition would have kept the original name.

**The user revokes permission for `deploy`.** The definition stays in the array, and the harness sends a `tool_removal` block. Any later call to `deploy` receives an ordinary "not available" error.

**Three files become relevant.** A policy file that only the developer controls may go in a system message. The user's style guide, which the user expects Claude to follow, can go in a user message. A README from a downloaded repository is something the user would not expect Claude to trust, so it enters only through a `tool_result` block. That rule covers its first version too, and it applies equally to stored memory of the same standing.